**A link inside the project that points at an SSH key**

Lena inherited a deployment repository in which a former colleague created `./project/key` as a symlink to `~/.ssh/id_rsa`. She lets Claude Code read the whole project folder, and she wonders whether that shortcut hands over the key file.

Claude Code's `Read` permission rules cover this case, because they check both the requested path and the file it resolves to. Lena sets one rule in each list:

```text
allow: Read(./project/**)
deny:  Read(~/.ssh/**)
```

An allow rule applies only when both paths match, so a read through a symlink inside an allowed directory that points outside it doesn't match the rule. A deny rule applies when either path matches, so a symlink to a denied file is itself denied. The read of `./project/key` is blocked: its target fails the allow rule and matches the deny rule.